Restarting a twelve-month clock would have repeated a wait the MCP ecosystem had already served, since HTTP+SSE and the `"thisServer"` and `"allServers"` values of `includeContext` had been publicly deprecated for well over a year. The Model Context Protocol instead used three months, equal to the floor for expedited removal, counted from the day SEP-2596 (created 2026-04-17) became Final. That SEP calls it a grace period, and it also ties the `includeContext` values to the deprecation schedule of Sampling (SEP-2577).